Nadia, a backend developer at a furniture manufacturer, reads in her OAuth vendor's guide that the client secret must arrive in the request body. She needs her MCP server credential's token renewals to follow that rule.

The Anthropic Terraform provider's `anthropic_beta_vault_credential` resource has two blocks for sending a secret under `auth.mcp_oauth.refresh.token_endpoint_auth`. `client_secret_basic` sends the OAuth client secret to `token_endpoint`, the URL used to refresh the access token, with HTTP Basic authentication. `client_secret_post` sends it in the POST body, so Nadia picks that one. Both blocks take the secret in `client_secret_wo`, which is sensitive and write-only. Terraform never stores that value, so when the secret changes she also changes `client_secret_wo_version` to send the new value in place.

```terraform
token_endpoint_auth = {
  client_secret_post = {
    client_secret_wo         = "example_client_secret"
    client_secret_wo_version = 1
  }
}
```